Whether a change to the Anthropic SDK for TypeScript needs a manual release depends on how it entered the anthropics/anthropic-sdk-typescript repository. A change that bypassed the automation may have to be released by hand. Publication to npm should happen on its own, the contributing guide states, when the change was made through the automated release PR pipeline.